# Recipe card: four `display` settings as Ruby hashes for Claude Opus 5.6

In the Claude Messages API, `thinking.display` picks the text held by two kinds of thinking block: reasoning blocks and progress update blocks. These Ruby hashes are values for the `thinking` field on Claude Opus 5.6, which uses adaptive thinking (Claude determines whether and how much to think).

```ruby
SUMMARY  = { type: "adaptive", display: "summarized" }
SILENT   = { type: "adaptive", display: "omitted" }
PROGRESS = { type: "adaptive", display: "updates" }
HEADINGS = { type: "adaptive", display: "titles" }
```

The key is `display:` because these are plain hashes. Code that builds the value with the typed Ruby class writes `display_`, with a trailing underscore.

**SUMMARY** puts summary text in both kinds of block. Nothing in a progress update block tells it apart from reasoning, so this setting suits a single combined log better than a separate progress feed. No beta header is involved.

**SILENT** leaves reasoning blocks and progress update blocks empty. It also works without a beta header.

**PROGRESS** empties the reasoning blocks and keeps summary text in the progress update blocks, which makes any thinking text that arrives a progress update. It requires the beta header `thinking-display-updates-2026-08-18`.

**HEADINGS** yields zero or more thinking titles per reasoning block, on the condition that the response is streamed. A progress update block holds one title at most. The beta header is `thinking-display-titles-2026-12-01`.

One combination never works: `display` alongside type `"disabled"` or `"between_tools"` returns a 400 error, whichever of the four values it holds. A helper that merges a display choice into every `thinking` hash should skip those two types on the models that accept them.